**I read that Qualified Health and the University of Texas System planned to take their Claude-powered screening beyond cardiology by the end of 2026. Is that accurate, and which specialties were named?**

That's accurate. Anthropic's customer story describes the initiative as expanding system-wide, building on its success at the University of Texas Medical Branch (UTMB). The plan it states is that, by the end of 2026, new deployments will help health systems across Texas identify patients eligible for evidence-based treatments in five specialties: primary care, vascular, gastrointestinal, rheumatology, and neurology. Those deployments were described as planned rather than completed. The underlying platform is Qualified Health's patient-identification system, built with Claude Sonnet 4.5, which began in cardiology.